An event-ticketing business runs a PHP storefront, a Ruby admin panel, and a Rust service for seat holds. The developer wants all three to draft customer messages with Claude, billed through Google Cloud, and needs the install line for each stack.

Claude Models on Google Cloud (Anthropic managed) is the Claude API run by Anthropic and reached through a Google Cloud project, and its SDK client is in beta. PHP installs the SDK with `google/auth` and uses `Anthropic\GoogleCloud\Client`:

```bash
composer require anthropic-ai/sdk google/auth
```

Ruby pairs the `anthropic` gem with `googleauth` and uses `Anthropic::GoogleCloudClient`:

```bash
gem install anthropic googleauth
```

Rust turns on the `google-cloud` feature, adds `tokio`, and uses `google_cloud::Client`:

```bash
cargo add anthropic --features google-cloud
cargo add tokio --features macros,rt-multi-thread
```

Each client resolves Google credentials and builds the base URL from project, location, and workspace ID.